A script that picks among several Claude models, Claude Opus 5 (`claude-opus-5`) included, may need to know what each one can do and where its limits lie. That information is available to code through a programmatic query, so the script can ask for it instead of relying on values typed in by hand. The Claude Platform feature that serves such queries about limits and capabilities is the Models API.